A developer at a customer support company is asked whether the organization now makes Workspaces keep copies of their transcripts somewhere outside the default location. He found a storage rule in the activity log, but it turned out to be about safeguards data.

The field he needs is `transcripts_storage`, on the `org_workspace_policy_updated` activity in the Compliance API feed (`GET /v1/compliance/activities`). That activity records an update to the organization's Workspace Policy. `transcripts_storage` says whether a Workspace that retains inference data must keep copies of its transcripts and cases in External Storage, and which storage it may use, after the update. Its value is an `Optional`, `RequiredAny` or `RequiredSpecific` object, or null.

The rule he first found, `safeguards_storage`, is a separate member of the same activity and concerns safeguards data. Either field is included only when the organization is enabled for it, so his code should tolerate `transcripts_storage` being absent.